`--full` and `--redo <section>` are two options that the litigation-legal plugin's setup skill offers to a user who has finished quick setup, the short path that fills most of the config with defaults. The first runs the whole interview and can be used at any time. The second repeats a single part of it.

```
/litigation-legal:cold-start-interview --full
/litigation-legal:cold-start-interview --redo <section>
```